**Credentials for Update Plugin**

Update Plugin, `POST /v1/organizations/plugins/{plugin_id}`, accepts an Admin API key that has the `write:plugins` scope. The endpoint is part of the Plugins API for Claude Enterprise organizations, and it changes and pins the version of an organization-owned Plugin that members are served. The key can be sent in the header `Authorization: Bearer $ANTHROPIC_API_KEY`.